During a storage cleanup, an operations engineer asks Claude Code to copy objects from one S3 bucket to another. The copy fails with a 403, and the body includes `operator blocks S3 and Cloud Storage copies`. A different cloud call earlier that week failed with `a call that its operator blocks`.

Both messages come from the organization's self-hosted Agent Proxy, which the session's requests pass through. They mean that whoever operates the proxy blocks that call with the `SELF_HOSTED_AGENT_PROXY_BLOCK_DANGEROUS_CLOUD_CALLS` setting. There are two ways forward. The engineer can use any alternative that the response body names. Or the proxy's operators can review the call types they block with that setting and decide whether the block should stay.